**My latest request contains no tool results at all, but the error path points way back to `messages.2.content.0`. Is the path wrong?**

The path is correct. For this async tools error, the Claude Messages API points at the call's running result, and that block can be an old one from earlier in the conversation, even when the request adds no new result. The full message looks like this:

```text
messages.2.content.0: a `tool_result` can set `status: "running"`, or follow an earlier result of the same call, only when the call's tool is a custom tool that the request defines.
```

Here the path names the first block of the third message. Find that block, see which tool its call used, and check that the request still defines it as a custom tool.